Displaying a caption in a Zoom Video SDK for Web app means knowing what was said, who said it and when. One event payload carries all of that: the words in `text`, the speaker in `userId` and `displayName`, and a Unix time in `timestamp`. It also holds the message ID `msgId`, the language code `language`, the final-or-interim flag `done`, and `source`, whose value is 'caption' or 'translation'. The transcription guide in the Zoom plugin for Claude receives this payload by subscribing to `caption-message`.

```javascript
client.on('caption-message', (payload) => {
  const { userId, displayName, text, done, source, timestamp } = payload;
});
```